Before buyers speak to a company, they come across whatever AI assistants, search, review sites and communities say, and they may need material to make the case inside their own organisation. A buyer experience audit examines what those places say. In the Kowalah plugin for Claude, the skill that runs this audit and considers what to give buyers is `buyer-enablement-tools`.